A Skill's main instructions that are closing in on 500 lines should be broken up, since an Agent Skill performs optimally when the `SKILL.md` body is shorter than that. The detailed material moves to separate files. What remains in `SKILL.md` is an overview that directs Claude to those files as needed, much as an onboarding guide's contents page directs a reader to a chapter. This way of arranging a Skill is called progressive disclosure.